**Q: Just checking my understanding: with the Lusha plugin in Claude, I'm told the price before any credits get used, and it won't start emailing my prospects on its own. Is that right?**

Yes on both counts. Revealing a contact through the Lusha plugin for Claude uses Lusha credits, and the cost of each reveal is shown to you before a credit is spent. As for outreach, Lusha's marketplace listing states that "Lusha does not send messages or add anyone to sequences." The plugin finds and enriches contact data, such as business emails and direct dials, but contacting those people is not something Lusha does.